**Recording a non-Claude turn: position and content types**

A turn from another provider's model has a set place and form in a Claude conversation: it is appended at the end of the history, written as `text` and `tool_use` content. Handled that way, it only adds to the conversation, and the thinking blocks that Claude produced earlier remain valid under preserved thinking, the feature that decides which earlier reasoning models such as Claude Opus 5.5 can use.